Each time a restaurant owner sends another supplier price list, a menu-costing app throws away the conversation with its agent and starts over with all the files. The developer assumed attachments were fixed at the start.

They can change later. In Claude Managed Agents (beta), the items attached to a session are called resources, and the PHP SDK manages them on an existing session through `$client->beta->sessions->resources`, which offers `add`, `list` and `delete`. The app uploads the price list and attaches it to the open session:

```php
use Anthropic\Core\FileParam;

$file = $client->files->upload(
    file: FileParam::fromResource(fopen('prices.csv', 'r'), contentType: 'text/csv'),
);
$resource = $client->beta->sessions->resources->add(
    $session->id,
    type: 'file',
    fileID: $file->id,
);
echo "{$resource->id}\n"; // "sesrsc_01ABC..."
```

The returned resource has its own ID, starting with `sesrsc_`. The app stores it, since that ID is used to detach the file.